**Where does the employment-legal setup record my role and my connectors, and does anything actually read that?**

The cold-start-interview skill of the employment-legal plugin, in Anthropic's claude-for-legal repository, tells Claude to write three sections into the plugin's config CLAUDE.md, placed immediately after that file's first section:

```
## Who's using this
## Available integrations
## Outputs
```

Their layout follows the template at `${CLAUDE_PLUGIN_ROOT}/CLAUDE.md`. The config file itself lives at `~/.claude/plugins/config/claude-for-legal/employment-legal/CLAUDE.md`. These sections have effects across every skill in the plugin. They drive the choice of work-product header, the label placed on outputs such as termination memos, and they drive how features fall back when an integration is missing.